Mira has been building visuals in Resolume Wire for a friend's album launch, and she wonders whether she could describe what she wants in ordinary sentences and have Claude operate the program. She would also like the connection to be an official one.

The Resolume Wire MCP Server matches that request. It appears as a plugin in the Claude marketplace on claude.com, under the line "Control Resolume Wire using natural language," and the listing calls it "the official Resolume MCP server." An MCP server is the piece that connects an AI assistant to another application, here Wire.

To get it, Mira opens claude.com/marketplace/plugins/resolume-wire-mcp-server and uses the "Add to Claude" link on that page. The listing requires Resolume Wire 7.26 or later, so she checks her installed version first.